Before adding plugin tests to the team's pipeline, an engineering manager named Olu wants to know how many model calls a ten-case suite will make, since they count against the plan's usage limits or the API bill.

For `claude plugin eval` in Claude Code v2.1.269 or later, the arithmetic is simple. A suite makes roughly cases × runs agent runs with the plugin, and the same number again for the no-plugin baseline, which repeats the runs without the plugin for comparison. At the default three runs, one case is six runs, so ten cases make about sixty.

Judging adds more. Every `llm` or `baseline` grader makes three short judge calls per run, on top of the agent runs. Olu should count those graders in each case as well as the cases themselves.